**I'm implementing folder listing on my MCP skills server. If a client points it at `SKILL.md` or at a path that isn't there, I planned to return an empty array. Fine?**

No, both cases are errors. In SEP-2640, the MCP Skills Extension (Final, created 2026-04-23), `resources/directory/read` applies only to directory resources, which are resources with `mimeType` `inode/directory`. When the URI does not exist, or when it exists but names something else, such as the file `skill://pdf-processing/SKILL.md`, the server MUST return error `-32602` (Invalid params). That is the code `resources/read` uses for unknown resources.

An empty `resources` array has a different meaning: it is the correct result for a directory that exists and has no children.